"Sitter availability never came back," reads a bug report at a pet-sitting marketplace. The agent asked for the lookup, yet the client never ran it. The client's loop sleeps until the session reports that it has gone quiet, with a webhook as a backup.

The session runs on Claude Managed Agents (beta) with async tools, which let the agent continue while tool calls are open. Here the agent was still comparing neighborhoods, and ongoing work keeps a session `running`. In that state `session.status_idle` might never be sent for the call, and the same holds for a webhook.

The right trigger is the call's own event. The client keeps an event stream open, and when `agent.custom_tool_use` arrives for an allowed call, it starts the lookup, keeps reading, and sends `user.custom_tool_result` once the lookup completes.